A newly written JSON schema makes its opening request slower than the ones that follow. A team that ships an invoice extraction schema on Claude Fable 5.2, for example, should expect extra time on the very first call that carries it. The wait comes from the Claude API compiling the schema into a grammar for structured outputs, and it is called first request latency. Claude models at version 5.5 or below, together with Claude Mythos Preview, all show this one extra delay when a specific schema is first used.